500 is a fixed ceiling in self-hosted Claude Managed Agents: the primary thread can't go past that many tool-calling replies in a row without an answer from a client or from a worker, the process that runs tools like `bash`. An MCP-only agent is a typical way to reach it. Separately, a turn stops when replies run out of room partway through a tool call, which you address by splitting up the request and recognize by a message starting `This turn stopped because 5 model responses`. Both cases surface as `tool_use_limit_reached_error`.